Elena sent a data analyst a link so that he could submit the Snowflake credential for Claude, and then learned that he has moved teams and a different colleague now holds the secret. She wonders whether to cancel the request or pass it along.

Both actions sit on the row for the unused link in Claude Tag's settings. A setup link that hasn't been used shows in the connector page's **Access from** table if the service already has a connector page, or on the **Claude's connectors** tab under **Setup links waiting for a teammate** if it doesn't. In either place, the row's **⋮** menu offers **Revoke link**, which Elena picks to withdraw it. The menu also offers **Copy link for another admin**, which lets her copy the link again, but only until the link expires. After expiry, that copy option is gone.